**Does the Common Room plugin always run a web search on my company? I assumed it did that every time.**

Not every time. The Common Room plugin's my-company-context.md reference, in Anthropic's knowledge-work-plugins repository, makes web search conditional: Claude is told to use it when Common Room's data on the user's company is sparse or looks stale. In that case, the search targets the company's customer case studies, product pages and marketing materials. The file's reason is that these fill gaps with fresh positioning context that Common Room firmographics, the descriptive business data on a company, don't capture alone.